The account team is the first stop for an organization that reaches Claude through a cloud platform and wants to extend a particular option to the customers of its product, known as end customers. That option is zero data retention (ZDR). Before anything else on ZDR in its user profile setup, the organization should ask the account team if offering it is possible.